Five kinds of material feed an earnings update report: consensus estimates (Bloomberg/FactSet), the company's earnings press release, its earnings call transcript, its investor presentation or supplemental materials, and its 10-Q filing as found on SEC EDGAR. Claude is instructed to look for the latest of each. The list is the data collection stage of the equity-research earnings command in Anthropic's GitHub repository anthropics/financial-services.